**`ZOOM_ZAK`**

`ZOOM_ZAK` is the host authorization token for start flows in a Zoom Meeting SDK app. The Meeting SDK reference in the Zoom plugin for Claude, a partner-built plugin in Anthropic's knowledge-work-plugins repository, lists it among the standard `.env` keys with the requirement "Host flows only". The token is generated via the Zoom REST API user token endpoint.